A geology software team retired `acme/core` by renaming it `acme/core-legacy`, and a rewrite now occupies `acme/core`. The developer wonders what an unedited saved list will do to Claude's access.

In the Claude Tag API (beta, Claude Enterprise organizations only), a Bundle grants repository access to Slack channels or workspaces and stores each name as of the last change to its list. Former names normally return `400` with `repository_renamed`. When another repository holds the name and the team may add it, Update Bundle Repositories accepts it if:

* the current name is sent too: `["acme/core", "acme/core-legacy"]`
* the list changed after the rename, so the new name is stored
* the repository was renamed twice without a stored-name update between, and the middle name is sent

Access then goes to the name's new holder, and a renamed repository left out is removed. The developer should read the current list before sending.